A marketing analyst who has just joined a large bank hears colleagues say that AI coding tools are only for developers. She wonders whether any big financial firm has opened such tools to staff who do not write software for a living.

JPMorganChase is one example. In an article dated November 9, 2026, titled "JPMorganChase expands Claude Code to more employees across the firm," Anthropic announced that JPMorganChase was rolling out Claude across the firm, to more employees beyond engineers. The rollout included Claude Code. Anthropic's article named groups outside core software engineering that were involved: product teams turning requirements into engineering backlogs, teams doing risk and controls assessments and program planning, and financial advisors, who were getting a new tool through Claude for Financial Advisors.